`pause_turn` as the `stop_reason` of a result from Claude's Message Batches API means that the turn did not complete. To continue it, submit the paused assistant content in a follow-up request, following the `pause_turn` continuation pattern. That follow-up can be a batch request or a synchronous one. A request that enables Resumable Messages (beta) is handled differently: it is continued in a later batch with its resumption token.